# Triage flow: narrowing down a `400` from the Plugins API

A `400` from the Plugins API has many possible causes. Asking these questions in order separates the account, the headers, the URL, and the payload.

**1. Does the message read `this endpoint is not supported for this organization type`?**
The caller is not a Claude Enterprise organization, and editing the request will not help. A related condition looks different: when the API is not enabled for the organization, the endpoints return `404`, just as they would for a missing resource.

**2. Does the request leave out the `ce-plugins-2026-09-01` beta?**
If so, look at the headers. A request without that beta returns `400` when:

* `anthropic-version` is missing or invalid
* it sends a beta that the API does not recognize
* it sends a beta that the organization has no access to
* it sends two betas that conflict

**3. Does the query string hold anything extra?**
An endpoint refuses any query parameter that it does not recognize. Compare each name with what that endpoint accepts, including parameters appended by an internal HTTP wrapper.

**4. Is it an upload, with a message about files being too repetitive?**
Content scanning is on, and the version's files together unpack to over 50 times the size of the archive that Anthropic stores for it. Anthropic can change that limit. A log or a data file is often responsible, so delete or trim it and upload again.

**5. None of the above?**
Two general meanings remain: the input is invalid, or the operation does not apply to this plugin or marketplace.